The Aurora connector, which gives Claude read-only access to Consilio data, provides four tools. A tool here is a named operation that Claude can call through the connector. The Claude marketplace listing names them as follows:

- `searchMatters`
- `searchWorkspaces`
- `searchDocuments`
- `searchTickets`

All four names begin with `search`, in keeping with a connector whose stated purpose is searching Consilio matters, documents and more.